**The two design stages of the Harness Loop plugin**

Harness Loop by Thinh Le, a Claude marketplace plugin that gives AI coding agents a five-stage process, places two design stages ahead of implementation. Stage 1 deals with the interface a user sees, and stage 2 deals with the technical structure of a change.

Stage 1 is conditional. Its skill, harness-ui-design, applies before a user-facing interface is built or changed, which includes new screens, visual changes and a project's first design system. The skill's purpose is to fix such things as tokens, type scale and layout. The agent that owns this stage is the designer, which is meant to be used before any interface component is built. Its scope is the visual system, the tokens, and named screens together with their states. According to the plugin's listing, the designer renders and checks its own designs.

Stage 2 has a trigger of a different kind. The harness-tech-design skill is used before implementing any change that adds or alters an interface, a data shape, stored state or a dependency, or behaviour across more than one area. The architect agent owns this stage. Before implementation begins, it settles the architecture, the exact contracts, the failure modes and the acceptance criteria, and those criteria are written as checks. The architect has one further job, which is to resolve project facts that are still unknown.

The two stages therefore settle different things in advance. The designer fixes how screens look and which states they have, and the architect fixes the contracts and criteria that implementation follows.